**Q: ZDR for our customers: step one is working out if we're promptable, yes?**

Not for zero data retention (ZDR). The requirements for promptable and non-promptable offerings are written for a different case, which is offering Enterprise Frontier Safeguards (EFS) to your own customers, known as end customers. For EFS, the classification of each offering sets which end customers you can serve and how many user profiles you need.

For ZDR, the starting point is checking which end customers are eligible. Begin with that check instead, and don't plan your ZDR work around the EFS offering requirements, such as the shared user profile that a non-promptable EFS offering can use on Claude Platform.